A board-game publisher's rules-assistant team inherits a Google Cloud organization with a network perimeter and limits on sharing with outside domains. The team wants to serve Claude to retail partners with Enterprise Frontier Safeguards (EFS), in beta (Preview on Google Cloud), on Claude Models on Google Cloud (Google managed).

Those two controls are VPC Service Controls and domain-restricted sharing, and either can block EFS setup. A platform using one of them talks to its Anthropic account team before starting. Its Google Cloud account team can also help.

For the perimeter, the requirement is to allow the EFS service accounts. The team finds them in two places: the file `cms-setup/accounts.tf` in the EFS Terraform module, and the setup commands that link a project and give access to the encryption key.